**Design note: Security posture events downstream of an existing feed reader**

*Context.* A service already copies the whole Activity Feed of Anthropic's Compliance API into a security information and event management (SIEM) system. The team now wants alerts on Security posture activities, the `org_security_control_attestation_updated` entries written when an attestation is made or changed. An attestation is a person's recorded statement about a security control.

*Ingestion review.* For a service that reads everything, the review has two items. One asks whether the handler forwards activity types and field values it does not recognize. The other asks whether the service picks up activities that become queryable late.

*Late data.* The current service advances `created_at.gte` after each run, so it only requests newer entries. That design loses any Security posture activity that turns up with a timestamp the service has already passed, and having no filter offers no protection. Fixed look-back windows with deduplication on `id` will be added.

*Alert timing.* An activity's `created_at` can lie well before the moment the service first sees it. Alerts that detect changes in Security posture can use the storage time in place of `created_at`, and this design chooses storage time. The service therefore records when it stored each activity.

*Schema.* Security posture events can be mapped to the Open Cybersecurity Schema Framework (OCSF). The team will use that mapping for the events it sends to the SIEM.

*Acceptance test.* A team member attests to a control, and the loop runs until it stores the resulting activity. The next run must leave a single stored copy.